The Worksheet tasks row of the Tier Design table, in the math teacher plan of the `k12-lesson-differentiation` skill (anthropics/k12-teacher-skills), is written last. Claude reads each tier's final worksheet from top to bottom and names every printed task in order, for example "P1 (tape diagram + frame), P2 (frame), P3". Nothing unprinted may be named, and no cell may be copied from another tier. According to the skill's math reference, the most common length overrun is a Worksheet tasks line that restates worksheet content instead of naming it.